**Build steps for a Zoom Video SDK Windows sample**

A Zoom Video SDK Windows sample is built in five steps, as laid out in the Zoom plugin's samples reference. Begin by opening the solution file, which has the `.sln` extension. Set the platform to x64, then set the configuration to Release. Build the solution, for which the shortcut is Ctrl+Shift+B. The last step comes after the build: copy the SDK DLLs to the output directory. Visual Studio 2019 or 2022 is among the prerequisites for these steps.